"Did someone on our team throw this away, and when?" A help desk technician at a logistics company gets this question from an employee who can no longer find a Claude project.

The project details in the Claude Compliance API include `deleted_at`, a date-time string or null. It holds the timestamp when the project was deleted by an end user, and it is null otherwise. A value in the field gives the technician both answers: an end user deleted the project, and at that time.

Before reading anything into a null, the technician should check `is_coordinated`, the boolean that is true when a project's conversations are remote sessions instead of chats. For those projects `deleted_at` is always null, so the field offers no deletion time to report.